**Prompt results from MCP servers on earlier protocol versions**

A Model Context Protocol (MCP) client may get a `prompts/get` result from a server that implements a protocol version older than 2026-07-28 and find no marker of the result's type. For backward compatibility, the client MUST read such a result as if the value were `"complete"`. The exception covers only earlier servers: one that implements 2026-07-28 MUST send the marker, which the client uses to decide how to parse the object. That marker is the `resultType` field of `GetPromptResult`.